A coder at a sports medicine clinic reads that a patient hurt a wrist falling off a bicycle and asks whether the fall itself needs a code. In ICD-10-CM, codes V00–Y99 are external-cause codes, which record how an injury happened. The `icd10-cm-skill` in Anthropic's Claude for Healthcare plugin says outpatient claims rarely carry them and most payers don't require them, because the injury code itself carries the claim. By default, then, the skill puts the wrist injury code on the claim and leaves the bicycle fall off. The condition for including an external-cause code is specific: the setting or the payer must specifically require external-cause reporting. The coder's practical check is whether her clinic's setting or this patient's payer has that requirement.